An insurance brokerage is opening twelve regional branches, and its integration developer must create a waiting line for callers at each one and let customers book a time to be phoned back.

Few permissions are needed, because several Zoom Contact Center queue endpoints share an OAuth scope, the permission string an app requests. The granular scopes reference in the Zoom plugin for Claude (`anthropics/knowledge-work-plugins`) maps creating a queue, batch creating queues with a template and scheduling a callback on a queue to `contact_center:write:queue:admin`. It maps getting a queue, listing queue templates and listing a queue's scheduled callbacks availability to `contact_center:read:queue:admin`.

Listing the queues themselves is separate and needs `contact_center:read:list_queues:admin`. To pick a template, create the batch, schedule callbacks and confirm the full list afterward, he requests:

```
contact_center:write:queue:admin
contact_center:read:queue:admin
contact_center:read:list_queues:admin
```